**Letting Claude work directly with your systems**

Claude is more powerful when it can operate on your own systems directly, and decisions about permissions and access stay with you. In Claude Cowork, the way to grant that reach is tool by tool. If you want Claude to use three different tools during a task, you set up three separate links, each one called a connector.